Saving a Zoom meeting video to disk, as shown in the Zoom plugin for Claude, begins by picking out recording files with `file_type` equal to `MP4`. The example then has axios request `file.download_url` with `responseType: 'stream'`, so `response.data` can be piped to `fs.createWriteStream`:

```javascript
const writer = fs.createWriteStream(`recordings/${meetingUuid}.mp4`);
response.data.pipe(writer);

return new Promise((resolve, reject) => {
  writer.on('finish', resolve);
  writer.on('error', reject);
});
```

The writer's `finish` event resolves the promise, and its `error` event rejects it. The plugin's Recording & Transcription guide wraps the request and the write in a function named `downloadRecording`.